**I treat revocation on `auth.claude.com` as all-or-nothing, so after a 503 I mark every connection as still live. Sound right?**

No, that assumption doesn't hold. At the revocation endpoint of Claude Platform OAuth, a beta service, `503` means the request didn't finish, and nothing is rolled back: any connection it ended stays ended. A retry with backoff, using the same parameters and a new client assertion (your identity provider's signed JWT), finishes the rest.

The retry's list won't show everything that ended. Suppose a profile had two connections and the failed request ended one of them. The successful retry lists only the other:

```json
{
  "revoked_connection_ids": ["ocon_01HV9Z"]
}
```

Connections that the earlier request already ended are left out of `revoked_connection_ids`. With `user_profile_id`, make that retry within a day.